**Structured outputs: an EFS ZDR exception**

Structured outputs in the Claude Messages API are rated "Yes (qualified)" for zero data retention, since the JSON schema is cached briefly, but one configuration removes them. Under Enterprise Frontier Safeguards zero data retention (EFS ZDR), which is in beta, using a customer-managed key turns off structured outputs with Claude Fable and Claude Mythos models. The exception is stated for EFS ZDR and for those models.